Dara, who maintains a logistics company's backend, spent an afternoon adding project instructions and a new extension to Claude Code. The next morning Claude behaved as if none of it existed, and her instinct was to rewrite everything in stronger language.

Rewriting comes too early. When Claude Code ignores an instruction, or a configured feature doesn't appear, there are three usual causes. The file didn't load at all. It loaded from a location other than the one Dara expected. Or a different file overrode it.

Her first job is to inspect what Claude Code really loaded and work out which of the three applies. Inside a session, `/context` shows what occupies the context window, `/doctor` runs a setup checkup, `/hooks` lists active hook configurations, and `/mcp` reports connected MCP servers with their status.